Marta wants one warning for destructive shell commands and another for leftover debug printing in her code, and she is looking for examples of how such rules are described.

The `/hookify:list` command in the hookify plugin, from Anthropic's claude-plugins-official repository, contains a sample table in which each rule pairs an event value with a regex pattern:

```
| Name | Enabled | Event | Pattern | File |
|---|---|---|---|---|
| warn-dangerous-rm | ✅ Yes | bash | rm\s+-rf | hookify.dangerous-rm.local.md |
| warn-console-log | ✅ Yes | file | console\.log\( | hookify.console-log.local.md |
| check-tests | ❌ No | stop | .* | hookify.require-tests.local.md |
```

Three event values appear in the sample: `bash`, `file` and `stop`. The first two rows correspond to Marta's goals, with `rm\s+-rf` as the pattern of the `bash` rule and `console\.log\(` as the pattern of the `file` rule. The `stop` rule uses `.*` and is shown as disabled.